**Wording `desc`**

Anthropic's clinical-note-extract skill, in the anthropics/healthcare repository, advises writing `desc`, the one-line description of each variable in an extraction schema, in the language of the clinical note rather than the language of the schema. It offers a comparison: "Primary diagnosis as the clinician stated it" extracts better than "ICD-10-CM code for primary dx." The skill's example schema follows that advice in its diagnosis field:

```json
"desc": "primary diagnosis as the clinician stated it"
```